Compaction shortens a long conversation, and the Claude SDK tool runner (beta) offers it in two kinds. With compaction at a token threshold, the API summarizes the conversation once it reaches that threshold. With compaction on demand, your code picks the moment. Pick one kind for each runner: as long as its `context_management` request parameter contains a `compact_20260112` entry, which configures the threshold kind, the runner is unable to compact on demand.